**Designing a `--continue` flag for a command-line tool**

Mei is writing a terminal utility for her shipping company's IT staff, with subcommands for activity, chats, users and sessions. She would like one `--continue` flag to fetch the next batch for any of them, and she needs to know what the flag must remember.

The Claude Compliance API pages results in two styles, so the flag maps to different fields:

| Endpoints | Read from the previous response | Send as |
| --- | --- | --- |
| Activity Feed, chats, chat messages | `first_id` or `last_id` | `after_id` or `before_id` |
| Directory, projects, sessions | `next_page` | `page` |

Directory endpoints include users, roles and groups. Her activity and chat subcommands use the first row, while users and sessions use the second. In both styles the value is opaque and is copied unchanged. Because the API rejects query parameters that an endpoint does not define, each subcommand sends only its own style.